A parent or guardian may have entered a person's age back when their Google account or Apple Account was first created. If the Claude mobile app now blocks that person as under 18 and the age seems wrong, they may need the parent's or guardian's help to review or update the account information. This situation can arise for accounts in a family group, for example Apple Family Sharing or Google Family Link.